**Why is there no credit card button on our Claude Enterprise invoice?**

*Our latest invoice on our sales-assisted Claude Enterprise plan came to about $62,000. I paid the last one by card, but this time the payment page doesn't offer it. Is something broken?*

Nothing is broken; the amount is the reason. Sales-assisted Claude Enterprise invoices accept either a credit card or a bank transfer (ACH or wire), but the card option is only available below $50,000. Any invoice of $50,000 or more must be paid by bank transfer, and the payment page hides the credit card choice for those amounts. An invoice of exactly $50,000 counts as at the threshold. For your $62,000 invoice, send an ACH or wire payment.